Priya's Model Context Protocol (MCP) server books meeting rooms, and halfway through one tool call it has to stop and ask the client a question. She has been testing this with a throwaway script that fakes the answers, and she works over SSH with no desktop.

The MCP Inspector TUI, the Inspector's terminal interface, replaces that script. It advertises `sampling` (a server asking the client for a model response) and both modes of elicitation (a server asking the user for input), `form` and `url`. She starts it against her stdio server:

```bash
npx @modelcontextprotocol/inspector --tui node build/index.js
```

She presses `Enter` on the tool and runs it. When the server's request arrives while the call is in flight, the TUI opens a full-screen dialog for it. Requests are shown one at a time, so a tool that asks two questions produces two separate dialogs.